**Custom skills and connected tools**

A custom skill (a folder with a `SKILL.md` file of instructions that Claude loads for matching tasks) can teach Claude how your team uses a tool you have connected. For an issue tracker, the skill might state which project new issues go in, which labels to apply, and which template to use. The skill supplies these conventions only. It cannot reach the service itself, since live data from another service is what an MCP connector provides.